A freight-quoting service loads its secrets through its own startup code. One deployment hands it an API key, and another hands it an access token. The developer isn't sure whether both strings go into the same place when connecting to Claude.

The Anthropic Java SDK has a separate builder method for each kind of credential. A Developer API key goes to `apiKey()`. An access token, such as one issued by Workload Identity Federation, goes to `authToken()`.

```java
AnthropicClient client = AnthropicOkHttpClient.builder()
    .apiKey("my-anthropic-api-key")
    .build();
```

The deployment that holds a token builds its client this way instead:

```java
AnthropicClient client = AnthropicOkHttpClient.builder()
    .authToken(accessToken)
    .build();
```

Here `accessToken` is the value that the startup code loaded. Passing a credential by hand is optional, because `fromEnv()` can find one from a CLI sign-in or from federation.